Elena, a site reliability engineer, left Claude Code counting down to her claude.ai usage limit reset and went to dinner. She expected a finished script afterward. What she found was `Usage limit reset · Continuing automatically` in the conversation, a little progress, and a permission prompt waiting for her answer.

Nothing went wrong. Automatic continue, available in Claude Code v2.1.234 or later for interactive sessions signed in with a claude.ai subscription, prompts Claude to pick the task up where it stopped once the limit resets. In the continued task, Claude Code still asks for permissions as usual. The work can therefore stop on a prompt while she is away.

A second kind of pause is possible on long jobs. If the continued task hits the usage limit again, the wait starts again. Automatic continue stops after three automatic continuations.